Inline agents and predefined agents are the two kinds of agents that the `anthropic_beta_agents` data source schema, in the Anthropic Terraform provider, distinguishes within its `multiagent_20261001` settings. Inline agents are not saved. Predefined agents are saved agents, each resolved to a specific version. The distinction appears both in `subagents`, which covers spawning session threads, and in `workflows`, which covers starting workflow runs:

```text
multiagent_20261001.subagents.enabled.inline_agents
multiagent_20261001.subagents.enabled.predefined_agents
multiagent_20261001.workflows.enabled.inline_agents
multiagent_20261001.workflows.enabled.predefined_agents
```